A vendor has reached one engineer at a target company but suspects that several other people there will weigh in on a purchase. He wants more names from the same employer. After showing a contact card, the Apollo plugin's enrich-lead skill offers a next action called "Find colleagues" for this purpose.

When the user picks it, Claude searches for more people at the same company with `mcp__claude_ai_Apollo_MCP__apollo_mixed_people_api_search`, Apollo's people search tool. The parameter that keeps results within one employer is `q_organization_domains_list`, which Claude sets to this company.

This differs from the skill's "Find similar people" action, which looks for the same title or seniority at other companies. The vendor wants the engineer's coworkers, so "Find colleagues" is the option that fits.